**Worked Example: Getting Started With an Unfamiliar Python Library**

A developer has joined a project that depends on a Python library he has never used. He has a long document about the library and a small function to write. He makes three requests to Anthropic's Claude, each drawing on a different use.

**Step 1: Condense the reading.** His first request is:

> Give me a concise summary of this document about the library.

Claude is great at brief summaries of lengthy material, so the request fits. Documents are one kind of text it summarizes, along with long articles, news stories, conversations and even books.

**Step 2: Ask to be taught.** A summary tells him what the document says, but he also wants instruction:

> Teach me how to use this library. I have never worked with it before.

Learning a new Python library is one of the things a person can ask Claude to teach. The same kind of request works far from programming. He could ask for a lesson on making Pasta Carbonara, on riding a pogo stick, or on the history of Uruguay in the 20th century.

**Step 3: Write the code together.** With the basics in place, he continues:

> Work with me on a function that uses this library to load my data.

Here Claude acts as a "pair programmer," a collaborator on the code as it is written, and it can be extremely helpful in that role. This project is in Python, the language Claude is best at. Had the codebase been in a different major programming language, he could still have asked, since Claude knows how to code in all of them.